**When the API refuses Claude Code for being too old**

Some models require a minimum Claude Code version, and a minimum version can also be required for an entire organization. If the running Claude Code falls short of either one, the API turns the request down with status 400. Reading the message shows whether the model's requirement or the organization's requirement is the one in play, since each has its own wording. Both kinds of refusal carry the same error code:

```text
claude_code_version_too_old
```